**Q: How does Anthropic's data team use Claude Tag for watching experiments and for its incoming question queue?**

With two loops, meaning recurring tasks that Claude runs on a schedule or in response to changes, both described in the team's August 13, 2026 article. In the test-monitoring loop, Claude provides readouts multiple times a day while a launch or experiment is being watched. During one experiment it noticed that the settings had changed partway through and helped the team catch and fix that early. The triage loop tracks the data questions channel in Slack. For each new question, Claude decides whether to answer directly, start a deeper investigation, or bring in a human.